Event staff at a conference organizer paste Slack channel IDs into a web form that looks up Claude's setup for each channel. Many submissions fail with `400`, and the developer wants to catch bad input in the browser.

The form calls the Claude Tag API, the beta API that manages Claude Tag in Slack for Claude Enterprise organizations only. Slack's own ID, sent in a query parameter or under `slack` in a request body, returns `400` when:

* It starts with the wrong letter. Channels start with `C` or `G`, and workspaces with `T`, or `E` for an Enterprise Grid. An API-issued `slch_` or `slws_` ID fails here.
* Anything other than capital letters and digits follows the first letter.
* It's longer than 32 characters.

This JavaScript check screens channel IDs against those rules:

```javascript
const looksValid = /^[CG][A-Z0-9]{0,31}$/.test(input);
```